`/ip-legal:takedown --counter` invokes counter mode of the takedown skill, part of the ip-legal plugin in Anthropic's claude-for-legal repository. This mode drafts a DMCA counter-notice under 17 U.S.C. §512(g)(3), the filing a subscriber uses to contest the removal of their content. The work starts by confirming the predicate, meaning the conditions that justify countering. It then drafts the notice per §512(g)(3) and runs a "loud gate", a prominent warning and confirmation step, before delivery. The result is a draft for attorney review.